Users of a recipe chat app stare at a blank screen until Claude's whole reply arrives. The app's Python developer wants the words to appear as they are written, and he also needs the complete reply at the end to save in his database.

Streaming in the Messages API covers both needs. The optional boolean `stream` parameter controls whether the response is streamed incrementally using server-sent events. When it is `true`, the SDKs return a raw event stream.

In the TypeScript, Python and Ruby SDKs, the recommended way to stream is `messages.stream()`. It sets `stream` for him and accumulates the events into the final message. With the Python SDK, he calls `messages.stream()` and doesn't set `stream` himself, which gives him incremental output for the screen and an assembled message to store.